# Worked Example: Sorting Tickets into a Launch Radar

Launch-watcher, an agent in the Product Counsel Plugin of Anthropic's claude-for-legal repository, is instructed to turn upcoming launch tickets into a digest called the "Launch radar". Suppose four hypothetical tickets fall inside its 30-day window.

**Ticket A** describes a feature built on "embeddings" with a "recommendation" panel. Both words are AI governance triggers, as are terms such as "LLM", "neural", "generative", "scoring" and "fine-tun" and vendor names such as OpenAI, Anthropic, Google AI, Cohere or Mistral. The agent file prescribes the flag "⚠️ AI component detected — needs AI governance triage before launch review." Had the ticket said only "automated", the word would count only in combination with a decision or action.

**Ticket B** moves a feature from "beta" to "GA" (general availability). The file flags this transition because commitments change. Country names, which signal jurisdictional expansion, and third-party vendors missing from the approved list are flagged too.

**Ticket C** already has legal sign-off, and **Ticket D** is a UI change with no legal trigger.

The file's output template has three groups:

```
📋 **Launch radar — [date]**

**Likely needs review:**
• [TICKET-123] [Title] — ships [date] — matches [calibration pattern]
• [TICKET-456] [Title] — ships [date] — ⚠️ AI component detected — needs AI governance triage
• [TICKET-789] [Title] — ships [date] — mentions [privacy keyword] — PIA likely required

**Already reviewed (FYI):**
• [N] tickets in window with legal sign-off

**On the calendar but looks fine:**
• [N] tickets — UI/infra/copy changes, no legal trigger
```

Tickets A and B belong under "Likely needs review", each listed with its ship date. Ticket C adds one to the second group's count, and Ticket D adds one to the third. PIA stands for privacy impact assessment. On a day when nothing needs review, the agent is to give a short all-clear.